Professional formatting of the summary files in the research-agent demo, an executive summary and a detailed findings file under `files/reports/`, is assigned to the report-writer subagent, one of the specialized agents in this multi-agent research system. Claude is told to use that subagent by the `/summarize` slash command in Anthropic's GitHub repository anthropics/claude-agent-sdk-demos.